Federating two Microsoft Entra tenants with the Claude API takes two federation issuer records in Anthropic's Workload Identity Federation, one for each tenant. The issuer URL is specific to the tenant (for v2.0 tokens, `https://login.microsoftonline.com/<TENANT_ID>/v2.0`), and Entra serves an OpenID Connect (OIDC) discovery document there. Since that document exists, each record uses discovery mode, selected by setting the `jwks` field's `type` to `discovery`:

```json
{
  "issuer_url": "https://login.microsoftonline.com/<TENANT_ID>/v2.0",
  "jwks": { "type": "discovery" }
}
```